**Why would an OCSF event for a Security posture activity list `host` under profiles, and where does the actor's type end up?**

A profile in the Open Cybersecurity Schema Framework (OCSF) is an optional set of attributes, and `host` is the profile that carries `actor`. When you map the `actor` object of a Compliance API Security posture activity to OCSF 1.6.0, add `host` to `metadata.profiles`. That value comes from your pipeline and is not read from an activity field.

The activity's `actor.type` is copied as is into `unmapped.actor.type`. For an activity performed by a user, the relevant parts of the event look like this:

```json
{
  "metadata": { "profiles": ["host"] },
  "unmapped": { "actor": { "type": "user_actor" } }
}
```